**Q: If I run `ant beta:agents retrieve ... > agent.json` and the request fails, does error text end up inside my file?**

That depends on which version of `ant`, Anthropic's CLI for the Claude API, you have installed. The request's method, URL and status go to stderr, so a plain `>` redirect leaves them on your terminal. The error message is the part that moved. From `ant` 2.17.0 it goes to stderr too and stays out of `agent.json`. Releases before 2.17.0 wrote the message to stdout, so on those it lands in the file.

To keep the failure details on 2.17.0 or later, redirect stderr separately:

```sh
ant beta:agents retrieve --agent-id "$AGENT_ID" > agent.json 2> error.log
```

On an older release, `error.log` would hold only the method, URL and status.